One street-level photo in a walking-tour app gets used three times: for a caption, for alt text and for a trivia question. The developer currently ships the picture's bytes to Claude on each of those calls. Uploading the photo once through the Claude Files API returns an `id`, and every later Messages API request can point at the stored picture with an `image` content block:

```json
{
  "type": "image",
  "source": {
    "type": "file",
    "file_id": "file_011CPMxVD3fHLUhvTqtsQA5w"
  }
}
```

The outer `type` is `image`. The nested `source` object has `type` set to `file` and carries the `file_id` taken from the upload response. This block is meant for image analysis and visual tasks, and it covers JPEG (`image/jpeg`), PNG (`image/png`), GIF (`image/gif`) and WebP (`image/webp`) files. Images are supported on all current Claude models, so the same block shape serves all three of the app's requests.